How an expansion tracker is structured, which rules govern an item's status and how items depend on one another are not spelled out in detail in the `expansion-update` skill, which updates international expansion projects in Anthropic's employment-legal plugin (claude-for-legal GitHub repository). That skill instead says to load a separate reference before substantive work begins. The schema, status rules and dependency logic are kept in the `international-expansion` reference skill.